**`analytics.cost.list` grouped by `organization_id` (Python SDK)**

`client.beta.organization.analytics.cost.list` in the Anthropic Python SDK calls the cost endpoint of the Usage and Cost Analytics API (beta). With a `read:analytics` key created at the parent organization level, `group_by=["organization_id"]` returns separate rows for each child organization linked under the parent. This call covers October 2026, and `row.cost.amount` is in cents.

```python
client = anthropic.Anthropic()

rows = client.beta.organization.analytics.cost.list(
    starting_at="2026-10-01T00:00:00Z",
    ending_at="2026-11-01T00:00:00Z",
    group_by=["organization_id"],
    limit=100,
)

for row in rows:
    print(f"{row.group.organization_id}: {row.cost.amount} cents")
```